**Q: With Claude Code's `hipaa-default` mod on, what happens when a plugin or a hook tries to call a tool our admin blocked?**

A: The mod's `blocked-tool` rule, in `hooks/rules/blocked-tool.ts`, handles that case. It hooks the `tool.check` event where `ceiling` is `deny`, the value set on a blocked or denied call. The rule refuses the call of a person's mod (a plugin built on a hooks module) or of a built-in mod, by any road. It also refuses the call of a settings `mcp_tool` hook that is not known as the organization's. That hook is skipped, while the call it guards goes on. The refusal names the tool.